`Get`, `Update` and `Delete` on `client.Organization.RBACGroups` act on a single RBAC (role-based access control) group in the Anthropic Go SDK, at `/v1/organizations/rbac_groups/{rbac_group_id}`. `Get` reads the group with a GET request. `Update` changes it with a POST request and an `anthropic.OrganizationRBACGroupUpdateParams` body. Those two return `*anthropic.RBACGroup`. `Delete` removes the group with a DELETE request and returns `*anthropic.DeletedRBACGroup`.

```go
client.Organization.RBACGroups.Get(ctx context.Context, rbacGroupID string) (*anthropic.RBACGroup, error)

client.Organization.RBACGroups.Update(ctx context.Context, rbacGroupID string, body anthropic.OrganizationRBACGroupUpdateParams) (*anthropic.RBACGroup, error)

client.Organization.RBACGroups.Delete(ctx context.Context, rbacGroupID string) (*anthropic.DeletedRBACGroup, error)
```